Twelve new support agents at an online retailer have been assigned to the right application in the company's Identity Provider, and all twelve appear in the synced directory. None of them shows up as a member of the retailer's Claude Enterprise organization. Ingrid, the organization's Owner, has rechecked the assignments twice and found nothing wrong.

With SCIM directory sync, the Enterprise feature that adds members automatically from the Identity Provider, this symptom calls for a look at seats. The organization needs enough purchased and available seats to add members. Ingrid opens Organization settings > Organization and access, checks the number of available seats shown there, and purchases additional seats if the count is too low. Once seats are available, she goes back to that page and clicks "Sync now" next to Directory sync (SCIM) so that accounts are provisioned for the waiting agents.